**My custom IAM policy allows `aws-external-anthropic:CreateInference`, yet Claude Platform on AWS returns a 403 `permission_error` naming an STS action. A teammate with `AnthropicFullAccess` has no trouble. Why?**

Your teammate's policy carries two AWS STS permissions that every calling principal needs, with SigV4 or an API key: `sts:GetWebIdentityToken` and `sts:TagGetWebIdentityToken`. The platform's gateway uses them to obtain a JWT as you and forward it to Anthropic. `AnthropicFullAccess`, `AnthropicLimitedAccess`, and `AnthropicReadOnlyAccess` include both, as does administrator access. Custom policies must add them, for example with these entries in `Statement`:

```json
{
  "Effect": "Allow",
  "Action": "sts:TagGetWebIdentityToken",
  "Resource": "*"
},
{
  "Effect": "Allow",
  "Action": "sts:GetWebIdentityToken",
  "Resource": "*",
  "Condition": {
    "ForAnyValue:StringEquals": {
      "sts:IdentityTokenAudience": [
        "https://api.anthropic.com",
        "https://platform.claude.com"
      ]
    },
    "StringEquals": {
      "aws:CalledViaLast": "aws-external-anthropic.amazonaws.com"
    }
  }
}
```

The condition limits `sts:GetWebIdentityToken` to gateway calls naming an Anthropic audience, as those three managed policies do.